A wholesale bakery's ordering agent replies politely each morning but sometimes places no flour orders, and nothing crashes. The developer needs to know whether the supplier rejected the agent or was simply down.

The agent reaches the supplier's MCP server through a `wag` credential, a workload authorization grant in Claude Managed Agents (beta, available by request) that authenticates the agent as itself. When authentication fails while the session is connecting to the server, the session emits a `session.error` event and the turn carries on without that server's tools, which explains the quiet mornings. The error type separates the two causes:

* `mcp_authentication_failed_error`: the grant or token was refused.
* `mcp_connection_failed_error`: the token endpoint was unavailable.

The developer should watch the session's events for `session.error` and branch on the type. Sending the session another message tries again, although Anthropic backs off after a refused grant.